**I was out for two days and never answered Claude's private offer in a Slack thread. Can I still take it up?**

Not through the suggestion itself. In Claude Tag, a private suggestion is the card labeled "From Claude, only you can see this" that offers to do something for you in a thread, and it expires after a day. Two days later, you are past that window.

You can still get the work done. Go to the same thread and @-mention Claude, typing `@Claude` followed by what you want it to do. After the one-day expiry, a mention in the thread is the way to have Claude carry out the task it had offered.